A receiving clerk checks the records for a failed casting and finds that the lot number was written only on the pallet tag. Nobody can say which individual parts came from which lot.

Gaps like this are covered by the `ncr-writeup` skill in Anthropic's Claude for Manufacturing plugin. When traceability is incomplete, for example with no lot number recorded or a lot recorded only at the pallet rather than the part, the suspect scope of the nonconformance report widens. The field `traceability_complete` goes false, with the reason attached. The skill calls a widened scope with an honest explanation a defensible position. The wider scope also persists: downstream, the plugin's `root-cause-capa` skill carries it forward and never re-narrows it. For the casting, the report states that the lot was recorded only at the pallet.